The `MCP-Protocol-Version` header tells an intermediary whether it can trust mirrored headers, the HTTP headers that repeat values from the request body. In the Model Context Protocol (MCP) Streamable HTTP transport, revision 2026-07-28, an intermediary that enforces policy from mirrored headers, such as routing or rate-limiting by tenant, SHOULD verify that this header names a version requiring header–body validation. When the version is older, or the header is absent, the intermediary SHOULD reject the request instead of trusting header values that are unvalidated.